The optional `version` field acts as a mode switch on UpdateAgent, the `POST /v1/agents/{agent_id}` call that edits a saved agent configuration in Claude Managed Agents (beta). It selects one of two behaviors:

- **Included (>= 1):** optimistic concurrency. The update is conditional on the version matching, and a mismatch returns 409.
- **Omitted:** an unconditional update, in which the last write wins.

In the Python and TypeScript SDKs the method is `client.beta.agents.update`, and in Go it is `client.Beta.Agents.Update`. The SDK adds the `anthropic-beta: managed-agents-2026-04-01` header to these calls automatically.